A new paradigm in which AI guides finance operations, something broader than simple automation, is the vision that Anthropic's case study attributes to the spend management company Brex. The same case study names two companies with which Brex is working closely to expand its Claude-powered capabilities in spend management. One is Anthropic, which makes Claude, and the other is AWS (Amazon Web Services), whose Amazon Bedrock service Brex uses to deploy Claude.